**Three things an Owner needs to add a tunneled server**

A connector URL, the authentication settings to choose, and an OAuth client ID if there is one: the engineer passes these to an Owner once a Claude Enterprise MCP tunnel is running. First check whether the OAuth authorization server is internal or blocks Anthropic through a source-IP allowlist, since some of those cases use other steps. Otherwise the Owner creates a custom connector (type **Web** if prompted), fills in URL, name and authentication, leaves **Tunnel OAuth configuration** off and clicks **Add**. The starting point is **Add** or **Add connector** in claude.ai's **Organization settings > Connectors**.